An email tool cannot work without a recipient, but its priority level can fall back to a default and has only two possible values. In a Claude API tool definition, the recipient is therefore listed in `required`, the priority is left optional and constrained with `enum`, and both properties carry a description. All of this is expressed in the tool's `input_schema`:

```json
{
  "type": "object",
  "properties": {
    "to": {"type": "string", "description": "Recipient address"},
    "priority": {"type": "string", "enum": ["normal", "high"], "description": "Delivery priority, normal if omitted"}
  },
  "required": ["to"]
}
```